**We run the `ant` CLI worker with `/workspace` as its workdir and want deliverables in `/data/results`. Is a system prompt line enough?**

Not for that path. In self-hosted Claude Managed Agents (beta), you do collect final deliverables by giving a directory's full path in the agent's system prompt, but the worker's file tools must be able to write to it. With the CLI worker, that means a directory inside the working directory, such as `/workspace/outputs` in your setup.

A location elsewhere, like `/data/results`, works only with an SDK worker. Add the directory to `allowed_roots` in Python, `allowedRoots` in TypeScript or `AllowedRoots` in Go, and name its full path in the system prompt as before.